**Is the thread ID enough to retrieve a thread?**

*I saved my thread ID and figured I could pass only that to get the thread back on Bedrock. Is that right?*

No, you need the session ID as well. The Get Session Thread (Amazon Bedrock) endpoint in the Claude API's beta Managed Agents interface takes two path parameters, and both are strings:

- `session_id` uniquely identifies the session that the thread belongs to.
- `thread_id` uniquely identifies the thread you want to retrieve.

They fill the two slots in the path:

```
GET /anthropic/v1/sessions/{session_id}/threads/{thread_id}
```

Store the session's ID next to the thread's ID so that you can build the full URL later.